You returned tool results to paused code in the Claude API's `code_execution` tool, and the next response asks for another tool with no execution result in sight. That can happen in programmatic tool calling, because the `code_execution` block gets its own result only when the code has finished. Reply with a user message holding just `tool_result` blocks, the same form used when a server tool is waiting to start. The follow-up request needs one addition: the `id` taken from the response's `container` field.